`ant auth logout`, from version 2.9.0 of the Anthropic CLI, revokes OAuth tokens in addition to deleting them. Revocation sends the tokens to a host: the `base_url` saved in the profile, or else the address in `ANTHROPIC_BASE_URL`. If that variable names a proxy or gateway, the proxy or gateway gets the tokens. Dropping the variable for the one command prevents this:

```sh
env -u ANTHROPIC_BASE_URL ant auth logout
```